Noor is debugging an agent that books meeting rooms and sometimes picks the wrong floor. Timing and token counts don't explain the mistake. She wants to see the messages and tool calls in her tracing tool instead of adding print statements.

A Claude API telemetry destination, the OpenTelemetry endpoint created with `POST /v1/organizations/telemetry_destinations`, can export them when `traces.content_mode` is `"content"`. Spans then contain the same metadata as in the default `metadata_only` mode, plus message and tool content.

```json
{
  "endpoint_url": "https://gateway.example.com",
  "workspaces": {"type": "all"},
  "traces": {"content_mode": "content"}
}
```

The mode isn't open to everyone. An organization with a data-handling restriction, such as under HIPAA, can't choose it. For such an organization the Claude API exports only metadata, even to a destination that already has `content` set.